Lookback is the backward search that Claude prompt caching performs for cache reads. For each Messages API request, the system first computes the prefix hash at the `cache_control` breakpoint and checks for a matching entry. If there is none, it steps back a block at a time and tests the hash at each earlier position, up to 20 positions per breakpoint. Lookback matches only entries that prior requests wrote. It does not detect stable content behind the breakpoint and cache it.